**The Low disk space notice (Claude Desktop on 3P)**

The **Low disk space** notice appears in Claude Desktop on third-party (3P) when the disk that holds the application-data directory has less than 10 GB free. Clicking **Manage storage** in the notice opens the **Storage** window, where users see Claude's disk usage and free space that their own sessions use. Administrators can't hide the notice or the window with a configuration key.